A calendar reminder pings every Monday at a landscaping-quote startup: "re-run the session review." The developer set it up after the first automated pass over the company's agent sessions finished, on the assumption that someone would have to kick off each later pass and pick out what was fresh.

On self-hosted Claude Managed Agents, risk detection already has that rhythm. A check is one pass over agent sessions, with each review calling Claude Haiku 5.5. After the first check, which covers the last 28 days, a check runs daily. Its scope is the sessions that were created or changed since the last check.

So a quoting session opened on Wednesday afternoon is picked up by the next daily check. One exception applies: checks stop at a daily spend limit of $2,000 USD at list prices.